`artifact_parent_organization_invites_enabled` is an update type in the Claude Compliance API. It records a change to the setting that allows email invitations to an artifact for people in other organizations under the same parent organization. The entry is part of the `updates` array of a `ClaudeOrganizationSettingsUpdated` activity from `GET /v1/compliance/activities`. A null `previous_value` means the setting had not been set for the organization, so it was off.

```json
{
  "type": "artifact_parent_organization_invites_enabled",
  "current_value": true,
  "previous_value": null
}
```